A chat client connected to a Claude Managed Agent through MCP has two models in play: the frontend Claude that reads the user's messages and the backend agent meant to do the work. Left without instructions, the frontend will try to reply on its own rather than forward the request, according to `skill.md` in Anthropic's TypeScript MCP server quickstart (anthropics/claude-quickstarts, `managed-agents/mcp-server-typescript`). The fix that file recommends is a set of Project custom instructions casting the frontend as a go-between, under the name relay mode.